Deciding who should act on lost reasoning in a multi-model Claude conversation starts with one question: did the harness change earlier content when the model changed? If nothing was edited and the new model simply cannot read the earlier `thinking` blocks, the owner of the routing policy has a choice to make, and the harness code is not at fault. If the switch led the harness to alter messages, the system prompt or tools, the code needs fixing. Preserved thinking on the Claude API calls the first case reasoning lost by routing and the second a prefix break.